**How to pass CLI flags to the Claude Code Base Action**

The Claude Code Base Action runs Claude Code in a GitHub Actions workflow. These steps set up a call and shape it with Claude Code command-line flags.

1. **Add the step.** Write `uses: anthropics/claude-code-base-action@beta` in your workflow file.

2. **Supply the prompt.** Under `with:`, put the text itself in `prompt`, or put the path to a file holding it in `prompt_file`.

3. **List the allowed tools.** CLI flags belong in the `claude_args` input. A single flag fits on one line:

```yaml
claude_args: '--allowedTools "Bash(git:*),Read,Glob,Grep"'
```

4. **Switch to a block for several flags.** The action's README uses a YAML `|` block, with one flag on each line, whenever more than one flag is passed.

5. **Cap the conversation.** Add `--max-turns` with a number. For example, `--max-turns 5` limits the run to five conversation turns.

6. **Adjust the system prompt if needed.** Use `--system-prompt "..."` to set a custom system prompt. To keep the default system prompt and add text to it, use `--append-system-prompt "..."`.

The finished step below appends an instruction to the default system prompt, allows a set of tools and limits the turns.

```yaml
- name: Run Claude Code with appended system prompt
  uses: anthropics/claude-code-base-action@beta
  with:
    prompt: "Create a database schema"
    claude_args: |
      --append-system-prompt "After writing code, be sure to code review yourself."
      --allowedTools "Bash(git:*),Read,Glob,Grep"
      --max-turns 5
    anthropic_api_key: ${{ secrets.ANTHROPIC_API_KEY }}
```